Anthropic's example ticket routing prompt for Claude is made of five key components:

1. The ticket text, inserted into `<request>` tags.
2. A clearly defined role as a classification system that determines the customer's core intent and needs.
3. Output format instructions: a one-sentence summary in `<summary>` tags, then the label in `<intent>` tags.
4. The valid intents: `Support, Feedback, Complaint`, `Order Tracking` and `Refund/Exchange`.
5. Few-shot examples, meaning a few sample requests shown with their expected output.